# Code review: a request body for Claude Tag Update Bundle

A teammate wants to reword the description of a Claude Tag Bundle, a named set of access for Claude in Slack. The proposed body for the beta Update Bundle endpoint of the Claude API is:

```json
{
  "display_name": "Support tools\nv2",
  "description": "  Access for the support channel  ",
  "instructions": ""
}
```

**`instructions` would be wiped.** An empty string here does not mean "no change." For both `description` and `instructions`, null or an empty string clears the stored value. Update Bundle is partial and every body parameter is optional, so the way to preserve a field is to omit it.

**`display_name` breaks the rules.** The name must be a single, non-blank line of at most 200 bytes in UTF-8, and this value contains a line break. If "v2" was added to dodge a name clash, drop it: two Bundles are allowed to share a name.

**Resending the name carries a risk.** When a Bundle receives two updates, the later one wins. If a colleague renamed the Bundle a minute ago, a request that repeats an older name replaces that rename. Sending only the field being changed avoids this.

**The padding in `description` does nothing.** Leading and trailing white space is stripped. A description made only of spaces is blank and clears the field. The limit is 2,000 bytes in UTF-8, so a length check should count bytes, not characters.

The corrected body is:

```json
{
  "description": "Access for the support channel"
}
```